"Sending redlines is a legal act — the counterparty will treat every edit as our negotiating position." A user whose Role is Non-lawyer is meant to see that warning, followed by a question about whether an attorney has reviewed the edits, and only an explicit yes lets the work continue. The Role comes from the `## Who's using this` heading of the team's practice profile, which Claude checks before redlines are sent. This gate is defined in vendor-agreement-review, a skill in the commercial-legal plugin of Anthropic's claude-for-legal repository.